A materials scientist is preparing a paper, and his co-author insists that every plot be traceable back to the raw measurements. He also has to search the scientific databases in his field and run a long computation on the department's GPU cluster.

Claude Science, Anthropic's research product in Claude, covers each of these needs. It lets researchers search scientific databases, and it runs hours-long analyses and GPU jobs on the researchers' own computing clusters. It also turns raw data into reproducible figures. The co-author's demand is met by the way those figures are delivered: every figure comes with the code that made it, so the scientist can read that code and check how he got from the data to the result.